A billing coordinator at a software consultancy finds that one engineer's spending cap is higher than she remembers, and she wants to trace the change to the request that caused it.

When a limit has an automatic raise, the `anthropic_beta_effective_spend_limits` data source in the Anthropic Terraform provider (public beta) names its origin. The string `items.auto_raise.spend_limit_increase_request_id` is the tagged ID of the spend-limit increase request whose automatic approval set the limit. Such IDs have the form `slir_...`.

The attribute sits inside `auto_raise`, which is `null` unless the row's `source` is the member's own per-user limit (type `user`) and that limit has an automatic raise. She will therefore find a `slir_...` ID there only on rows that meet both conditions.